**Worked example: reviewing pending changes with `/security-review`**

Suppose a developer has finished some edits in Claude Code and wants a security check. Claude Code ships a slash command for this by default, so the developer runs:

```
/security-review
```

The command performs a comprehensive security review of all pending changes. The README of anthropics/claude-code-security-review says that it offers the same security analysis capabilities as the Claude Code Security Reviewer GitHub Action workflow, integrated directly into the Claude Code development environment.

The developer then reads about how the Claude Code Security Reviewer filters its results. To keep the focus on high-impact vulnerabilities, it automatically excludes findings that are low-impact or prone to being false positives (reports that are not real vulnerabilities). Open redirect vulnerabilities are among the excluded kinds, along with Denial of Service vulnerabilities, rate limiting concerns, memory/CPU exhaustion issues and generic input validation without proven impact.

Although the default command is designed to work well in most cases, the developer's organization has its own view of which findings are worth reporting. Customizing the command takes two steps:

1. Copy `security-review.md`, found under `.claude/commands/` in anthropics/claude-code-security-review, into the project's own `.claude/commands/` folder.
2. Edit that copy to customize the security analysis. Here the developer adds organization-specific directions to the false positive filtering instructions, which is the example of an edit that the README gives.